Sam, who maintains a sports-highlights generator, signs in to a partner lab's Claude API organization with `ant auth login --profile research`. Back in the team's Terraform project, nothing plans anymore.

The project's default block of Anthropic's Terraform provider looks like this:

```hcl
provider "anthropic" {
  organization_id = var.organization_id
}
```

With no `profile` argument, the block uses whatever the environment provides, such as a federation profile named in `ANTHROPIC_PROFILE` or the active `ant auth login` profile. Each login makes its profile active, so the block now uses `research`, unless an environment variable comes earlier in the credential lookup order. Because that profile belongs to a different organization, the provider stops with an error before any plan or apply.

The fix is to restore the earlier profile:

```bash
ant profile activate default
```